Some content in an Agent Skill, a directory that packages expertise for Claude on Claude Platform, is free in token terms for as long as it goes untouched. Reading a bundled reference file puts its text in the context window. Running a bundled script with bash adds only what the script outputs, never its code. These files, loaded as needed rather than at startup or on trigger, form the tier called Level 3+: resources.